Each block of thinking that claude-haiku-5-5 generates, each tool call it emits, each piece of output it writes, and each tool result it processes changes one number that the model can see: the tokens left in its current agentic loop. That number is delivered server-side, injected at points throughout the conversation. It is the budget-countdown marker, which appears when a Claude API request uses task budgets, a beta feature turned on with the header `task-budgets-2026-03-13`.